Porting a Claude cost report from raw URLs to C#, a developer at a freight forwarder has two query fragments left to translate. One splits results by project, and the other keeps only a few chosen projects.

```
group_by[]=claude_project_id
claude_project_ids[]=claude_proj_...
```

In the SDK for the Usage and Cost Analytics API, the grouping parameter takes the text after `group_by[]=`. His C# code therefore passes `claude_project_id` in `GroupBy`, and a tag grouping would pass `tags.claude_project[cost_code]` the same way. The project IDs go in `ClaudeProjectIds`.

Other clients spell the names differently. The base names are `group_by` and `claude_project_ids`. Go uses `GroupBy` and `ClaudeProjectIDs`, Java uses `groupBy` and `claudeProjectIds`, and PHP uses `groupBy` and `claudeProjectIDs`. The `ant` CLI flags are `--group-by` and `--claude-project-id`. Reporting by project and project tag is in beta under the header `analytics-usage-cost-2026-08-24`.